**Briefing: legal judgments that `/legal-hold` leaves open for verification**

The `legal-hold` skill in the Litigation Counsel plugin (`litigation-legal`, anthropics/claude-for-legal) drafts preservation notices and marks several points for confirmation.

*Forum.* The skill states that preservation duties differ materially by forum. State practice departs from federal common law (via Zubulake, Residential Funding and Rule 37(e)), states vary on trigger timing, scope, sanctions and spoliation remedies, and obligations such as SEC Rule 17a-4 or HIPAA overlay civil rules in some matters. A draft's trigger, scope and sanctions exposure are a starting point to confirm with counsel before issuing, refreshing or releasing.

*Governing rule.* Ahead of issuance, Claude is instructed to establish the jurisdiction and whether the duty arises from common law, a rule of civil procedure, a regulatory obligation or a contract. It must confirm when the duty attaches, what must be preserved and the sanctions exposure, with primary citations and the forum flagged. Uncertainty is to be stated, and outside counsel must then sign off before issuing.

*Scope and custodians.* Both carry an `[SME VERIFY]` tag. Overbreadth burdens operations, narrowness risks spoliation, and the custodian list separates defensible preservation from a gap argument.

*Marking.* The notice goes to custodians as an external deliverable, so it takes the template's attorney-client marking and omits the `PRIVILEGED & CONFIDENTIAL — ATTORNEY WORK PRODUCT — PREPARED AT THE DIRECTION OF COUNSEL` header. The correct marking is to be confirmed for the jurisdiction and matter.

*Non-lawyer users.* Without attorney review, they get a 1-page brief on matter and trigger, proposed scope and custodians, the forum's rule, spoliation exposure, risks and questions for the attorney. The skill points them to a regulator's referral service, for example the SRA/Bar Standards Board in England & Wales.